**How many signing secrets should my Inference hooks verifier be able to hold at once? I designed it for exactly one.**

Make room for two. Rotating the signing secret for Inference hooks (Claude Enterprise organizations only) is an immediate cutover, yet requests signed with the previous secret can still reach your AI security server for about a minute afterward, along with anything that was already in flight. A verifier that knows only the new secret rejects those late arrivals. During the switchover, accept a signature from either one. Given a Python function `verify(secret, headers, body)` that returns `True` for a valid signature:

```python
valid = verify(new_secret, headers, body) or verify(previous_secret, headers, body)
```